`"$defaults"` is the literal string that keeps Claude Code's built-in auto mode classifier rules in a list alongside your own. When you accept a draft from `/auto-mode-setup`, Claude Code includes `"$defaults"` in each of the `allow`, `soft_deny`, and `hard_deny` lists that the draft adds entries to, so built-in rules you haven't replaced stay in effect. One exception applies: if you already wrote an `allow` list without `"$defaults"`, Claude Code doesn't add it there.